**Troubleshooting a financial model made with Claude**

**Symptom: you are still gathering figures by hand from several platforms.**
Claude reaches financial data providers through connectors, which let it base its work on current data. In Claude's settings, browse the connector library for tools from trusted financial partners and enable the ones your firm uses.

**Symptom: the comparable company multiples on the valuation sheet are out of date.**
Manual updates are unnecessary once S&P Capital IQ or Daloopa is connected. Tell Claude, "Pull latest healthcare SaaS comps and update the valuation sheet," substituting your own sector. The benchmarking then stays current as public market multiples shift.

**Symptom: the analysis lacks market context, such as a benchmark for customer concentration.**
Check whether Web Search is enabled. It is optional for financial modeling, but it is what lets Claude incorporate current market context and historical scenario precedents, including sector growth trends.

**Symptom: the projected growth seems too aggressive.**
Have Claude compare the projection with real trajectories. It can research how similar companies, either portfolio companies or public comparables, grew at the same stage, and then tell you whether your forecast is reasonable or overly optimistic. A direct closing question works, such as "Does our path match reality or are we being too aggressive?"

**Symptom: a cell shows an error, or a formula is hard to follow.**
Download the model, open it in Excel and use Claude for Excel, available on all paid plans. It traces errors to their source and explains any formula, with cell-level citations for every calculation. It can also test a different scenario without breaking the dependencies in the workbook.